**Decision guide: does Form Design & Copy cover the task?**

Automations.app offers Form Design & Copy through the Claude plugin marketplace. According to its listing, the plugin comes with 12 skills for designing website forms and for writing conversion-focused copy for them. The questions below match common form tasks to what the listing describes.

**Is the wording the problem?** The plugin writes the text of a form. That covers thank-you messages, validation errors (the notices that appear when an entry is rejected), consent copy, field labels, and CTAs, which is short for calls to action.

**Is a preview of the form needed?** Responsive HTML form previews are among the things that the plugin creates. A responsive preview adjusts its layout to different screen sizes.

**Should the form run over several stages?** Designing multi-step flows is a listed capability.

**Is the form hard to use on a phone?** The listing says that the plugin improves mobile accessibility.

**Are two versions of a form competing?** An A/B test compares two variants, and the plugin plans such tests with the stated aim of more qualified leads.

**Will the form be embedded with Poptin?** Guidance for Poptin embedded forms is included in the plugin, and the listing marks it as optional.